**I built a skill in Claude and want to send it to a coworker, but I can't find a "Share" button anywhere. Is that something I turn on in my own settings?**

No, it's controlled at the organization level. On Team and Enterprise plans, the "Share" button for skills shows up only once at least one sharing toggle is enabled. There are two: Skill sharing, and, on Enterprise plans only, sharing with groups. An organization owner enables them under Organization settings > Skills, so ask your owner to check there. If your organization uses custom roles, your role must also include the Share skills with groups capability.